**Final SEPs in MCP are frozen records**

A Final SEP (Specification Enhancement Proposal) in the Model Context Protocol (MCP) is a frozen record of the design as accepted. If the specification has diverged from it since then, the specification governs. Problems found at that point are reported as issues against the specification, not as edits to the SEP. The rule differs while a SEP has not yet reached Final: during that time, problems are raised on the SEP's pull request.